**A colleague told me the MSCI plugin for Claude only covers index data. I work mostly on climate and private markets, so is it any use to me?**

Your colleague's description is too narrow. According to MSCI's listing in the Claude marketplace, the MSCI Connector gives access to MSCI's proprietary data and analytics across five areas: index, portfolio risk, sustainability, climate and private assets research. Climate and private assets are both named explicitly. One condition applies: MSCI describes the access as "entitlement-based," so it is tied to your entitlements to MSCI's data. Index work is well represented among the connector's tools, with names such as `fetch_index_data`, but it is one of the five areas that MSCI lists.